**Pipeline trigger check for Claude Code in GitLab CI/CD**

The pipeline trigger is the event that starts the GitLab job in which Claude Code runs. In Claude Code for GitLab CI/CD (beta), it can be a manual run, a merge request (MR) event, or a note event listener or webhook that reacts to comments. When Claude does not respond to `@claude` commands, verify that one of these triggers is actually starting the pipeline. Claude Code does its work inside that job, so a mention gets no answer if the pipeline never starts.